**Q: We've been matching Claude Code tool spans to our log events by timestamp, and it's flaky. I assumed there was no shared key. Is that right?**

There is one: `tool_use_id`. In Claude Code's OpenTelemetry traces (beta), the `claude_code.tool` span carries `tool_use_id`, which is the id of the model's `tool_use` block for that call. For a call made from code in Code Mode, it is an ID that Claude Code generates instead.

The same value appears as `tool_use_id` on `tool_result` events, on `tool_decision` events and in hook payloads, so you can join the span to any of those records. The attribute `gen_ai.tool.call.id` repeats the value under the OpenTelemetry GenAI semantic convention. The `claude_code.tool.execution` span also has both attributes, with the same value as its parent `claude_code.tool` span.